How long can a reminder about a dog's grooming appointment be? Not very, so the Java developer at a pet salon chain set the output ceiling to 4096 tokens on Claude Sonnet 5.5, where the `between_tools` thinking type turned off up-front thinking. She wonders whether that number can stay when the service moves to Claude Opus 5.6.

It should go up. Claude Opus 5.6 rejects `between_tools` with a 400 error and has thinking on for every request. Its thinking tokens count toward the same `max_tokens` allowance as the reply, so the limit has to leave room for both. Raising it from 4096 to 16000 is one example:

```json
{
  "model": "claude-opus-5-6",
  "max_tokens": 16000,
  "output_config": { "effort": "low" },
  "messages": [{ "role": "user", "content": "..." }]
}
```

The field's name depends on the SDK. It is `maxTokens` in Java and PHP, and `MaxTokens` in C# and Go.